An engineer at a freight-quoting company planned to upgrade the quoting assistant with a one-line edit, shown here in Python:

```python
model = "claude-opus-5-5"  # Before
model = "claude-fable-5-2"  # After
```

That is the correct ID change for moving from Claude Opus 5.5 to Claude Fable 5.2. One step may have to come first, though. The company's workspace runs under a legacy zero data retention (Legacy ZDR) arrangement, and Claude Fable 5.2 requires 30-day data retention unless Anthropic expressly authorizes otherwise.

Before touching anything else, an organization with Legacy ZDR should either turn on 30-day retention for the workspace or confirm its eligibility with its Anthropic account team. Skipping this means that, on the Claude API, each request to Claude Fable 5.2 fails with a 400 `invalid_request_error`. Once retention is settled, the model ID edit can ship.